The Padlet connector for Claude has a stated limit on board formats. According to its Claude marketplace listing, it "does not yet fully support" Sandbox, which is the whiteboard format of the Padlet visual board platform. The connector works with Padlet's other board formats.